**Halting a background job without losing its work**

Lena, a data engineer, left a Claude Code session running in the background to migrate some pipeline scripts, then learned that the requirements had changed. She wants the job to end, yet she still needs the record of what it did and the files it touched.

The `/stop` command does this. It stops the background session she is attached to, or the one she sends it to as a peek reply. The transcript is kept, and so is any worktree the session was using.

Ending a session and walking away from it are different actions. On another day, when Lena only wants her terminal back while the job carries on, `/stop` is the wrong choice: she should type `/exit` or press `←`, either of which detaches without stopping the session.